The value of `name` in an `auth.issuers` entry is used twice by a self-hosted Claude Managed Agents server. First, it is the label that stands for that OpenID Connect issuer in log lines. Second, the server records it as part of the creator of each resource. The field is required and has no default, so every issuer entry in the YAML settings file has to supply one.

```yaml
auth:
  issuers:
    - name: contractors
      issuer_url: https://idp.example.org
      audiences: [cma-server]
      roles:
        - group: "vendor-*"
          role: user
```